**Client support for MCP Enterprise-Managed Authorization**

Enterprise-Managed Authorization, the Model Context Protocol (MCP) extension that puts an organization's identity provider in control of MCP server access, is not supported uniformly: support varies by client. Like other MCP extensions, it is opt-in and never active by default. The MCP client application alone is usually not enough, because the extension typically also requires client-level support from the organization's IT team. The MCP client matrix shows the current implementation status across clients.